**Token exchange from AWS gives `401` `authentication_error`, "Authentication failed". No detail. Where's the actual reason?**

It's in the Claude Console. That `401` from a Workload Identity Federation exchange is opaque, so the response body won't tell you what was wrong. Open the authentication history page at `https://platform.claude.com/keys/workload-identity?tab=history` to find the deny reason.

Two causes are worth checking first. For tokens from AWS STS, the most common one is an `iss` mismatch: your account's STS issuer URL must equal the registered `issuer_url` exactly. For EKS projected tokens, it is an `aud` claim that doesn't match the federation rule, such as `sts.amazonaws.com` where `https://api.anthropic.com` is expected.